# Migrating an existing tool runner loop to early start

The tool runner in the Anthropic Python and TypeScript SDKs runs the agentic loop for the beta browser and computer toolsets. Unless told otherwise, it waits for Claude's response to end before running that turn's calls. Early start lets it begin a browser or computer call while the response is still streaming.

**Step 1: pass both options to the runner.**

| Python | TypeScript |
| --- | --- |
| `stream=True` | `stream: true` |
| `run_tools_eagerly=True` | `runToolsEagerly: true` |

**Step 2: update the loop body.** With `stream` on, every pass through your loop over the runner hands you a stream instead of a message. Code written for message objects has to change.

**Step 3: revisit the approval callback.** The SDK still consults the URL policy, the file policy and `confirm`, your approval callback, before a call runs. What moves is the timing: `confirm` can be called while the response is incomplete.

**Step 4: leave ordering logic alone.** A toolset keeps running its calls one at a time, in the order Claude wrote them. A failed call still stops that toolset's later calls in the same turn. Early start introduces no parallelism within a toolset.

**Step 5: audit the exits.** A call that has started can't be taken back. Look for two situations: a response that is cut off, for instance at `max_tokens`, and a loop that you leave early. In both, an action already under way still occurs, and Claude never reads its result. Decide whether your task can tolerate that before enabling the option.